To reduce noise in a review posted on GitHub, the Detailed Review goes inside a collapsible `<details>` tag, labeled with a `<summary>` line:

```markdown
<details>
<summary>Detailed Review</summary>

[full review content]

</details>
```

The checklist of actionable items gets its own collapsed block, headed `<summary>Actionable Feedback (N items)</summary>`. The Recommendation and the Summary are left uncollapsed at the top. This posting template belongs to `.claude/commands/review-pr.md`, the `review-pr` command in the anthropics/claude-cookbooks repository.